**What goes in the repo for skills, memory stores and vaults**

Credentials have no place in the file that defines a Managed Agents vault. Such a file, for example `vaults/team.yaml`, is limited to `display_name` and metadata, because it describes just the container. A memory store is written as YAML too, as in `memory_stores/notes.yaml`. Skills differ by being directories, recognized by a root `SKILL.md` such as `skills/pr-summary/SKILL.md`. These are the layouts that Anthropic's `ant` CLI expects when syncing with `ant apply`, which requires version 2.18.0 or later.